Raising `output_config.effort`, the Messages API setting for how many tokens Claude spends, is the recommended response when Claude Opus 4.7 reasons shallowly about a complex problem. It is preferred over rewriting the prompt to compensate. The exception is a workload whose latency needs force effort to stay low. In that case, add targeted guidance to the prompt, as in this Python request:

```python
import anthropic

client = anthropic.Anthropic()

response = client.messages.create(
    model="claude-opus-4-7",
    max_tokens=4096,
    messages=[
        {
            "role": "user",
            "content": "This task involves multistep reasoning. Think carefully before responding. Order these build steps by dependency: deploy, test, compile.",
        }
    ],
    output_config={"effort": "low"},
)
```